How should a harness give Claude Fable 5.2 fresh status on every turn without losing earlier reasoning? Append the update as a new turn and never rewrite the one sent before. Claude Fable 5.2 has preserved thinking, so the Claude API checks that the messages preceding a replayed `thinking` block are the ones that produced it; one edit invalidates every block after it. Status that changes each turn at the end of the transcript is called tail state, and re-rendering it in place is a fixable, Tier 2 break.